Progress updates are the right choice on Claude Platform when two requirements hold together: users should get a status line between Claude's tool calls, and no reasoning should appear on screen. Displaying interleaved thinking, which is the reasoning Claude does after a tool returns, does not meet the second requirement, because it puts that reasoning in front of the user.